Greta, a research engineer in a soil science lab, attaches a server of instrument tools to an agent. She would rather start with every tool off than switch them off one at a time.

In the beta Claude Managed Agents API, `BetaManagedAgentsMCPToolsetDefaultConfigParams` is the default configuration for all tools from an MCP server. Its optional `enabled` field decides whether tools are enabled by default, and it defaults to true if not specified. Greta therefore has to set it explicitly:

```json
{
  "enabled": false
}
```

The other optional field, `permission_policy`, is the default permission policy for tools from that server. The resolved form of these defaults is `BetaManagedAgentsMCPToolsetDefaultConfig`. To turn on an individual tool afterward, she uses `BetaManagedAgentsMCPToolConfigParams`, whose `enabled` field overrides the `default_config` setting.